`claude attach` connects to a Claude Code background session, and agent view offers another way to attach. Either route enters the terminal's alternate screen, which has no native scrollback. This holds even in screen reader mode, the opt-in plain-text interface that otherwise prints scrolling text and leaves it in the terminal's scrollback.

```bash
claude attach
```

The behavior matches that of other attached sessions and has not been adapted for screen reader mode. Pressing Left Arrow on an empty prompt, or Ctrl+Z if a dialog has focus, gets back out.